# Glossary of file terms in Claude Managed Agents

**Beta header.** The value `managed-agents-2026-04-01`. Adding files to Managed Agents is a beta feature on the Claude API, Amazon Bedrock, Claude Platform on AWS, and Claude Models on Google Cloud (Anthropic managed).

**File ID.** An identifier such as `file_abc123`. It is the value of `file_id` in a session resource and the argument to a download.

**Idle.** A session state that says nothing certain about output listings. Files the agent wrote to `/mnt/session/outputs/` may reach the Files API list a few seconds after the session goes idle, so repeat the listing after a brief wait if one is missing. A listed file has completed its upload.

**Resource.** Something attached to a session, such as a file. In Python, file resources are supplied at creation in the `resources` array of `client.beta.sessions.create()`, or later with `client.beta.sessions.resources.add(session.id, type="file", file_id=file.id)`. One session supports up to 500 files.

**Resource ID.** An identifier such as `sesrsc_01ABC...`, returned when a resource is added or listed. Removing a file from a session uses this ID.

**Session ID.** An identifier such as `sesn_abc123`. Passing it as `scope_id` restricts a file listing to that session, a filter that requires the beta header.

**Zero data retention (ZDR).** An arrangement for which this feature is not eligible, apart from self-hosted Managed Agents under Legacy ZDR. A session is a stateful resource whose transcript persists until you delete it.